Priya looks after her company's shared collection of skills and plugins. A colleague tells her he proposed a plugin last week, yet nothing is waiting for review and no one remembers approving or rejecting it. She wants to know what happened and which build he had offered.

The Claude Compliance API activity feed answers this. When a pending submission to the organization library is withdrawn before any reviewer decides on it, the feed records an `org_library_submission_withdrawn` activity. Priya can filter for it:

```
GET /v1/compliance/activities?activity_types[]=org_library_submission_withdrawn
```

In each record, `source_plugin_version_id` gives the version that had been submitted, and `source_plugin_id` identifies the member's own skill or plugin. The `reason` field is `"requester"`, `"source_removed"` or `"unspecified"`. Submissions that were accepted or denied appear under a different type, `org_library_submission_resolved`.